**Q: How should I write commit messages for Anthropic's Ruby SDK, and how do I mark a change that affects compatibility?**

The anthropic-sdk-ruby repository uses Conventional Commits, which drive release-please and the changelog. The types are `feat(scope):`, `fix(scope):`, `chore` and `docs`, while `test` and `ci` commits are hidden. A `!` or a `BREAKING CHANGE:` footer cuts a major version. The CLAUDE.md guide describes that as rare and a maintainer call, so contributors leave those markers off and describe the compatibility impact in the pull request instead.